At a car-rental company, everyone knows that weekend rates change only after a regional manager signs off. The pricing agent, built on the Claude API, changed one anyway, and its developer had assumed it would know better.

Claude doesn't know an application's approval policy, its security boundary or its UX surface. The work is divided: Claude emits tool calls, and the harness, meaning the developer's code around the model, handles them. The sign-off rule therefore belongs in the harness.

To enforce it, the developer exposes rate changes as a dedicated tool with typed arguments such as location and new rate. When Claude calls that tool, the harness intercepts the call, shows it to the manager in the company's own interface, and runs it only after approval.